**Q: No managed connection, no CLI. What is Claude supposed to do under Anthropic's warehouse skill?**

Ask the user to authenticate, then stop. That is the last of three options in the "Executing queries" block of the warehouse skill skeleton, the placeholder version of its main data warehouse skill that Anthropic shared in a June 3, 2026 article on self-service analytics. The priority order reads:

```
1. **[Managed connection]** (if available): [query tool] / [schema tool]
2. **[CLI fallback]** (if installed): [default project, fallback project]
3. **Neither** — ask the user to authenticate, then stop
```

A managed connection, with its query tool and schema tool, comes first whenever one is available. The command-line fallback is second and applies if it is installed. The brackets stand in for Anthropic's internal specifics.